The Prior Authorization Review skill, a Claude Code skill in the anthropics/healthcare repository, chooses a custom letter template by looking for keywords in file names. There are two keywords for each of the three decision types:

- Approval letters: "approval" or "approve"
- Denial letters: "denial" or "deny"
- Pend letters: "pend" or "pending"

A template whose name contains the relevant keyword is used to generate the notification letter for that decision type.